**Q: How many designs come out of a Binder Gauntlet run, and what do I get with each one?**

A run of Anthropic's `binder-gauntlet` skill for Claude Code gives you a panel of about 30 de novo miniprotein designs, each 50 to 120 residues long. Six things accompany every design:

- its sequence
- a model of the designed complex
- the site it targets, with the reason that site was chosen
- interface-confidence scores from at least two structure-prediction programs
- a check that those programs agree on the pose
- a structural-cluster label

The panel is one of two deliverables, the other being a validation dossier. The scores are predictions, and the guide warns that a confident prediction does not prove that a design binds.